A backend developer wants her Claude Agent SDK agent, written in Python, to stop modifying the `/secrets` folder at the root of the build machine's disk, because another tool generates its contents. She added `Edit(/secrets/**)` to her deny list, yet the rule never blocked a write there.

The leading slashes decide where a path pattern points. In `allowed_tools` and `disallowed_tools` (TypeScript: `allowedTools` and `disallowedTools`), a pattern that begins with `//` is an absolute path, while a single `/` means a path inside the session's working directory. Her rule matched a `secrets` directory inside the project, not the one on disk.

```python
from claude_agent_sdk import ClaudeAgentOptions

options = ClaudeAgentOptions(
    disallowed_tools=["Edit(//secrets/**)"],  # /secrets on disk
)
```

The corrected rule blocks Claude's file tools under `/secrets`. A script that Claude runs and that opens files itself can still write there.